**Redrawing a GTK widget on the main thread after each Zoom frame**

After every raw video frame from the Zoom Video SDK is converted to RGB, the GTK drawing area needs a redraw, and the Zoom plugin's Linux guide `raw-data-vs-canvas.md` triggers that redraw on the main thread. Its example does not call `gtk_widget_queue_draw` inline in `onRawDataFrameReceived`. It places the call inside a small callback that ends by returning `G_SOURCE_REMOVE`, with `drawing_area_` as the user data. The function that schedules this callback is `g_idle_add`.

```cpp
// Trigger redraw on main thread
g_idle_add([](gpointer user_data) {
    gtk_widget_queue_draw((GtkWidget*)user_data);
    return G_SOURCE_REMOVE;
}, drawing_area_);
```